The callback from Claude's approval page brings the person back to your connector's authorization server during sign-up with Claude (beta). The server identifies them in four steps:

1. Use your `state` to find Claude's saved request, and check the callback's `iss`.
2. Exchange the code, then validate the ID token.
3. Search for an account by `sub`, then by email address. An address match can require a login first.
4. If there is no account, present your privacy policy and your own terms before creating one.